# The judge in a language migration

When a codebase is ported from one language to another, someone has to decide when the port is finished. Anthropic's Claude Code Migration Kit, a starter kit for running large-scale migrations with Claude Code, assigns that decision to what it calls a judge. The judge is one harness that evaluates the original code and the ported code on equal terms. In the kit's view the original code is the executable spec, and the judge is how that spec is queried. A migration without one has no exit condition. The kit advises building it early, while the old code still runs and before any translation can bias the work.

Equal terms impose a design rule. The kit's prompt `prompts/00b-judge-setup.md` requires the judge to reach both implementations through the same external interface, whether a CLI, HTTP, file I/O or an exported API, and never through source-language internals. A test that imports an internal function dies with the old language and cannot see the new code, so it cannot judge anything.

That rule divides an existing test suite into two classes. A **portable** test can be expressed as an external call that both implementations answer. An **internal-bound** test depends on functions, private state or language features that will not exist in the target language. Internal-bound tests stay behind, although the behavior they guarded is noted so that it is not lost.

Sorting tests this way is the first of three steps that the prompt has Claude carry out using a workflow; rewriting for portability and validating against known answers follow. Claude starts from the test census in call #3 of the feasibility report, confirms it against the code itself, and reports the two counts as a grep/file receipt rather than a narrated total.